Fresh, uncached content and response inclusion control for agentic workflows are both beyond the basic web fetch tool, `web_fetch_20250910`, in the Claude API. Each comes through an optional parameter tied to a minimum tool version. Skipping the cache, which adds latency, is done with `use_cache`, accepted from `web_fetch_20260309` onward. Response inclusion is configured with `response_inclusion`, accepted from `web_fetch_20260318` onward. Azure-hosted deployments on Microsoft Foundry are confined to the basic tool and get neither option.